Each round of tool use adds two turns to a conversation that a Go program manages by hand: Claude's reply, then a user turn with the tool outputs. The Anthropic Go SDK has a helper for every step. Claude's `Message` becomes a history-ready `MessageParam` through `resp.ToParam()`. An output becomes a `tool_result` block through `anthropic.NewToolResultBlock(id, content, isError)`, and the blocks become a user turn through `anthropic.NewUserMessage(blocks...)`. Don't send that user turn when there are no results.

```go
messages = append(messages, resp.ToParam())
toolResults := []anthropic.ContentBlockParamUnion{
    anthropic.NewToolResultBlock(block.ID, "5", false),
}
messages = append(messages, anthropic.NewUserMessage(toolResults...))
```